Translation between two specific languages is best requested from Claude with a prompt that names both of them: the source language and the target language. The same prompt may also limit the reply to the translated text. One instruction for the Claude API that does both:

```
Translate the user's message from German to Korean. Respond with only the translation.
```

The first sentence identifies German as the source and Korean as the target, and the second one restricts the output.